The dsar-response skill in Anthropic's privacy-legal plugin recognizes that some data subject requests are combinations of rights. Its example is "delete my account and send me my data first", which invokes both deletion (removing the person's data, subject to exemptions) and portability (providing the data in machine-readable format). The skill tells Claude to handle such a message as two linked requests.